Sketching a design on a whiteboard, a software architect tries to decide which parts of an agent-building product his team should own and which should come ready-made. He wants an example of a clean split.

Cresta Conductor has two layers. Beneath sits the Claude Agent SDK, a general-purpose execution harness that manages gathering context, calling tools, and writing and running code, and adapts based on results. On top is Conductor, which Cresta designed as the control plane for agent development specific to customer experience (CX). Conductor layers Cresta's CX workflows, tools, and domain context over the SDK, bringing together conversation data, domain expertise, and development practices. It then governs each agent run through policy, observability, verification, and feedback-driven improvement. The generic execution work comes from the SDK, and the CX knowledge and governance come from Cresta.